The `anthropic.types` module of the Anthropic Python SDK supplies four types for Claude's search results feature: `SearchResultBlockParam` for a citable result, `TextBlockParam` for its text, `ToolResultBlockParam` for a tool's reply and `MessageParam` for conversation entries. A list of `SearchResultBlockParam` objects is passed directly as the tool result's `content`. In this example, `tool_use` is Claude's tool call block.

```python
from anthropic.types import SearchResultBlockParam, TextBlockParam, ToolResultBlockParam

ToolResultBlockParam(
    type="tool_result",
    tool_use_id=tool_use.id,
    content=[
        SearchResultBlockParam(
            type="search_result",
            source="kb://article-1234",
            title="Office Hours",
            content=[TextBlockParam(type="text", text="The office opens at 9:00.")],
            citations={"enabled": True},
        )
    ],
)
```